**Worked example: reading errors from a Client View join**

A developer embeds a meeting with the Zoom Meeting SDK for Web in Client View and branches on `err.errorCode`, following the error-code reference in the Zoom plugin (a Claude plugin in Anthropic's knowledge-work-plugins repository).

```javascript
ZoomMtg.join({
  // ... options
  success: (res) => {
    console.log('Joined successfully');
  },
  error: (err) => {
    switch (err.errorCode) {
      case 3004:
        alert('Incorrect meeting password');
        break;
      case 3712:
        console.error('Signature invalid - check SDK secret');
        break;
      case 4012:
        console.error('OBF token required for external meetings');
        break;
      default:
        console.error(`Error ${err.errorCode}: ${err.errorMessage}`);
    }
  }
});
```

Suppose the code is `2`. That is MEETING_NOT_INIT, and the developer fixes it by calling `init()` before `join()`. Its neighbors are `0` SUCCESS, for a function invoked successfully, and `1` FAIL, a general function error that calls for checking parameters and SDK state.

Next comes `3004` WRONG_MEETING_PASSWORD, an incorrect password. The parameter to verify is spelled `passWord` in Client View, while Component View uses `password`.

The `3712` case is SIGNATURE_INVALID: signature verification failed, so the SDK secret and the signature generation need review. The other two signature errors fall through to `default`. `3705` SIGNATURE_EXPIRED requires a new JWT signature with a valid `exp`, and `3708` ROLE_ERROR requires role 0 (participant) or 1 (host).

Finally, an anonymous join to an external meeting hits `4012` NOT_ALLOW_ANONYMOUS_JOIN. The reference says such joins are blocked starting March 2, 2026, and that a valid OBF or ZAK token, passed as `obfToken` or `zak`, must be provided. If that token is invalid or missing, `default` logs `4013` USER_LEVEL_TOKEN_NOT_HAVE_HOST_ZAK_OBF, and the developer verifies that it is not expired or malformed.